**Self-hosted Claude Managed Agents on Docker Compose: readiness stays `degraded` and turns keep failing. I've already ruled out `ANTHROPIC_BASE_URL`. What's next?**

Read the server log, which shows what failed:

```bash
docker compose logs -f cma-server
```

`cma-server` is the server's service in the Compose stack. Ruling out the base URL first was the correct order. One known cause of these symptoms is running `docker compose up` in a terminal where `ANTHROPIC_BASE_URL` is `http://127.0.0.1:8400`, which makes the server call itself in place of the Claude API. If Compose was started from a terminal without that setting, the cause lies elsewhere, and the `cma-server` log is where self-hosted Claude Managed Agents records the failure.